**I tried putting my workspace's name into the Get Workspace URL on the Claude API. Shouldn't that work? What goes in that slot?**

The slot takes the Workspace's ID, not its name. Get Workspace (`GET /v1/organizations/workspaces/{workspace_id}`) has exactly one path parameter, `workspace_id`, which is a string containing the ID of the Workspace. An ID looks like `wrkspc_01AbCdEfGhJkLmNpQrStUvWx`, so a request path for that Workspace would be:

```
/v1/organizations/workspaces/wrkspc_01AbCdEfGhJkLmNpQrStUvWx
```

The name is something you receive in the response: the returned `Workspace` object carries it in the `name` field, next to the `id` field. Replace the name in your URL with the ID and send the request again.